**Q: Last month's eval score is our "before" number for the preserved-thinking work. Good enough?**

Only partly. That score is a clean baseline only if those runs got no 400s from the Claude API's preserved-thinking check, which fails replayed `thinking` blocks after earlier content changes. Write it down, but the baseline proper is two other numbers, taken on the same test slice before any fix: the share of conversations with at least one prefix break, and the turn at which each conversation first breaks. Count conversations instead of requests, because one stale block fails again on every later request that replays it, and a per-request count overstates the damage.